Prompt injection, credential and PII exposure, data exfiltration and intent drift are the four examples of rogue agent actions named in one Claude Marketplace listing. (PII stands for personally identifiable information.) The vendor, Runlayer, says that it protects businesses from actions like these through the feature it calls Runtime Security, one capability of its AI security and enablement platform powered by Claude.